Some entries on a wedding-photography app's "in progress" list never clear. The developer reads `tool_use_id` from every result event, and only the built-in tool calls get ticked off.

Claude Managed Agents has three result events, and each identifies its call with its own field. `user.custom_tool_result` carries `custom_tool_use_id`, `agent.tool_result` carries `tool_use_id`, and `agent.mcp_tool_result` carries `mcp_tool_use_id`. The TypeScript reference custom tool loop (`@anthropic-ai/sdk` 1.19.0 or later, beta namespace) marks a call closed when its result appears:

```typescript
switch (event.type) {
  case "user.custom_tool_result":
    states.set(event.custom_tool_use_id, "closed");
    break;
  case "agent.tool_result":
    states.set(event.tool_use_id, "closed");
    break;
  case "agent.mcp_tool_result":
    states.set(event.mcp_tool_use_id, "closed");
    break;
}
```

`states` is a `Map<string, string>` from call ID to state. A closed call needs no further action, so the loop doesn't prompt for it or run it again after a reconnect.